**What is Rubrik Code Guardian, and who is it meant for?**

Rubrik Code Guardian is an AI code security service powered by Claude. Its Claude Marketplace listing describes the users as security and engineering teams, and the job as finding the vulnerabilities that attackers would actually exploit. The listing sums up the aim in one line: "Find the attack paths in your code that matter, and fix them first." An attack path here means a route to a customer's systems formed when separate weaknesses link together, so the service concentrates on exploitable routes and on the order in which to fix them.